**Q: I want my QuickDesign café video to have no background music but keep the room noise. I assume I need to list the sounds to keep, like chatter and the espresso machine?**

You don't, and the `quickdesign` skill advises Claude against it. To suppress the layered music bed and burned-in subtitles, it adds only two short lines to the video prompt:

```
No music score.
No subtitles or on-screen text.
```

The skill says not to enumerate ambient sounds you want to keep, and its example of what to leave out is "street noise, café chatter, espresso machine". Its reasoning is that Seedance, used through the default model `seedance-2.0-r2v`, produces natural ambient audio on its own, and that over-prescribing makes the audio feel scripted.